**Missing metadata or text in a large MCP result**

Parts of a very large MCP (Model Context Protocol) result may not reach a host using the TypeScript Claude Agent SDK, by rules from release 0.3.295. MCP Apps tools lost `structuredContent` or `_meta` above 8,388,608 JSON characters. Ordinary MCP tools lost a result `_meta` above 1,048,576 JSON characters (SDK-server tools excepted) and text blocks' `_meta` above 65,536 in total. A long result that was saved to a file, or cut when saving failed, lost text beyond 500,000 characters and carried a note of the amount. All of these caps applied to `tool_use_result`.